**Reading one field from an MCP tool result**

Getting `temperature` out of a Model Context Protocol (MCP) tool result in TypeScript takes three checks first: the value is present, it is an object, and it is not an array. A cast to `Record<string, unknown>` then permits the property access.

```typescript
const sc = result.structuredContent;
if (sc && typeof sc === "object" && !Array.isArray(sc)) {
  const temp = (sc as Record<string, unknown>).temperature;
}
```

This pattern is called a narrowing guard. It became necessary with SEP-2106 (created 2026-01-06, Final), under which `structuredContent` may hold any JSON value.